The Ideal Customer Profile guide in the lead-finder skill of Anthropic's Small Business plugin illustrates ranking by value with two hypothetical customers. One brought in USD 40,000, takes 70 days to pay and left after a year. The other brought in USD 22,000, is in year four and pays in 12 days. According to the guide, the first is not better than the second, since value counts tenure and payment speed as well as revenue.